Late in a debugging session, a developer of webinar tooling has set up a Windows app to receive one presenter's unprocessed video from Zoom, yet the frame callback never fires.

The Meeting SDK (Windows) skill of the partner-built Zoom plugin (anthropics/knowledge-work-plugins repository) lists the key APIs for self-rendered video, where the app draws raw frames itself:

```
createRenderer()
IZoomSDKRenderer::setRawDataResolution()
IZoomSDKRenderer::subscribe(userId)
IZoomSDKRendererDelegate::onRawDataFrameReceived(YUVRawDataI420*)
IZoomSDKRendererDelegate::onRawDataStatusChanged(RawDataStatus)
IMeetingRecordingController::StartRawRecording()
```

`createRenderer()` creates a renderer for one participant, `setRawDataResolution()` sets the quality, and `subscribe(userId)` binds the renderer to a participant. `onRawDataFrameReceived` is the frame callback, and `onRawDataStatusChanged` reports status changes.

The last line is the one to check in his code. The skill states that `StartRawRecording()` must be called before frames flow, so a renderer that is created and subscribed without that call receives no frames.